# Troubleshooting: missing tabs and dropped connections in the MCP Inspector TUI

**Console, Network or Auth is not in the tab bar.**
The MCP Inspector's terminal interface (the TUI) shows these three tabs only for the transports they apply to. Console (`o`) carries `stderr` from a connected stdio server process. Network (`n`) carries HTTP traffic for SSE and Streamable HTTP servers. Auth (`a`) covers HTTP and SSE servers. For JSON-RPC request, response and notification history, open Protocol (`p`).

**Subscriptions, Skills or Tasks is absent.**
Connect first. These tabs wait for a connected server that supports resource subscriptions, the skills extension or Tasks, respectively.

**The server offers the Events extension, yet Events never appears.**
That extension exists only on the 2026-07-28 protocol and later, so the tab also needs a modern-era connection. Set `protocolEra: "modern"` on the server's entry. The Events tab (`e`) then lists event types, subscribes by poll or push, and reports each subscription's status and occurrence log.

**The server list is not the expected one.**
Check which file was loaded. Without `--catalog`, `--config` or an ad-hoc target, the TUI uses the writable default `~/.mcp-inspector/mcp.json`. `mcp-inspector --tui --catalog mcp.json` seeds an empty writable catalog when the file is missing, whereas `mcp-inspector --tui --config mcp.json` is read-only and errors in that case.

**The connection dropped after a keypress on the Auth tab.**
Pressing `s` there runs Clear OAuth State, which also disconnects a live connection. The same tab displays OAuth state with the access token's decoded claims and has a Use DPoP toggle on `x`.

**Some Network rows are labeled `DISC`.**
Those are Server Card and AI Catalog requests.